**Startup errors: `does not honor` and `did not register your hooks`**

These two phrases appear in Claude Agent SDK startup errors tied to `onFailure: "block"` (`on_failure="block"` in Python), the matcher option that blocks an action when a hook callback fails. `does not honor` means Claude Code doesn't support the option, so update Claude Code or remove the option. `did not register your hooks` means the session was already running and didn't register them, so start a new session. Either way the query fails at startup and sends no prompt. The option needs TypeScript Agent SDK v0.3.317 or later, or Python Agent SDK v0.2.177 or later.